**Midnight UTC on the end date**

At 00:00 UTC on its end date, a Security posture attestation ceases to be in effect; the cutoff is the start of that day, not its close. A client of the Claude Compliance API cannot work out this moment from the security posture response, because the `attestation` object has only `state`, `attested_at`, `comment` and `attested_by`. What decides is `state`, where `review_due` signals that the end date has come. To see the date itself, if one was saved, read the attestation activity's `review_date`.